**During a traffic spike we got refusals from the Claude API although fallback was configured. Can load stop the second model from answering?**

Yes. One reason a refusal comes back despite fallback is that the fallback model couldn't run. When that model was rate limited or overloaded, `stop_details.recommended_model` in the refusal names a model, so look at that field on the responses from your spike.

Rate limiting and overload aren't the only situations in which no fallback runs, and Anthropic's "When no fallback runs" guidance lists the other cases. After you've found the cause in the response, you can retry the request on another model yourself, provided the refusal category allows it.